# Specification: a two-stage launcher for Claude Managed Agents

This spec describes a launcher for a weekly dependency-audit task, split into a provisioning stage and a run stage.

## Stage 1: provision (once)

- **P1.** Create the agent with `POST /v1/agents`. Set `model`, `system`, `tools`, `mcp_servers` and `skills` here as top-level fields. This step comes first because a session requires the ID of an existing agent.
- **P2.** Persist the returned `agent_id`. The run stage must never call `agents.create()`.
- **P3.** Choose the environment's `config.type`. Use `"cloud"` to run the container on Anthropic's infrastructure, or `"self_hosted"` to execute tools on our own.

## Stage 2: run (weekly)

- **R1.** Load the stored `agent_id`.
- **R2.** Reconcile the task against its resources before creating the session. Each action (read the lockfile, query the registry, file a ticket) must map to a configured tool or MCP server. Each MCP server must have a vault credential. Each referenced file must be mounted and each host reachable. Abort on any gap: a session lacking a tool, credential, data mount or context discovers this mid-run, flails and gives up, however clear the instructions are.
- **R3.** Create the session with `POST /v1/sessions`, pinning the agent version so that audits are reproducible. The `agent` value takes this shape:

```json
{"type": "agent", "id": "agent_abc123", "version": 3}
```

## Changing the agent

- **C1.** Apply config changes with `POST /v1/agents/{id}` and do not create a second agent. An update that changes the agent yields a new version.
- **C2.** Move the version pinned in R3 deliberately, after the new version has been tried.